**Keeping one client's files away from another's**

Confidentiality between engagements in Anthropic's employment-legal plugin rests on a rule from its matter-workspace skill: a skill working in one matter must never read files in any other matter's folder. The matter-workspace skill presents this rule as the confidentiality guarantee for which the setting exists. It applies whenever a certain flag in the practice-level CLAUDE.md is `off`, which is the default state in the plugin as published in the claude-for-legal repository. That flag is `Cross-matter context:`.